Thinking blocks from another model, meaning reasoning that a different model produced earlier in the conversation, should still be sent back to the Claude API. The API drops whichever ones the current model can't read, and it doesn't charge for them. Removing them in your own code has a downside, because stripping them yourself also loses a fallback credit.